**I'm handling the delete error codes in my Compliance API client, but one 403 came back with no code at all. The message starts "Your API key can delete this kind of". What is that?**

It tells you that your key may delete only inside its own organization, and that organization doesn't hold the project. Project and file deletes for a project in the new projects experience can return this 403 `permission_error` without an error code in `error.details.error_code`, so the opening words `Your API key can delete this kind of` are how you recognize it.

Resend the request with a key that covers only the project's organization. Note also that this response can follow an earlier call that already deleted the project.